Ranking five Claude models from cheapest to most expensive by base price (input / output per million tokens) begins with Claude Haiku 5.5, from $0.10 / $0.50. Claude Sonnet 5.6 follows at $2 / $10, then Claude Opus 5.6 at $4 / $20 and Claude Fable 5.2 at $8 / $40. The top spot, $10 / $50, belongs to the legacy Claude Fable 5. Using the Batch API halves input and output prices, which for that model works out to $5 / $25.